For two afternoons, the lead engineer at a veterinary-clinic scheduling company has hunted for a sign-up button. She wants to run her appointment agents on her own server with self-hosted Claude Managed Agents, and the pages that she opens show only a note about access.

Access to self-hosted Claude Managed Agents is by request, and the request goes to the company's Anthropic account team. Her next step is to contact that team.

The path is shorter if she already belongs to a Claude Console organization that has access. In that case she signs in to the Claude Console at https://platform.claude.com, switches to that organization, and reloads the documentation page that she was reading. Once she is running a self-hosted server, she should expect the `web_search` and `web_fetch` tools to be off by default.